**`system` and `tools` must match at three stages**

`system` and `tools` have to be identical across three groups of Claude API requests for kept thinking to hold on a preserved-thinking model such as `claude-fable-5-2`:

1. The requests that produced the thinking.
2. The compaction request.
3. The requests sent after it.

Kept thinking means thinking blocks in turns that follow the compaction block, and a difference at any stage makes it fail. One exception exists: a tool marked `defer_loading: true` that nothing has referenced. Compaction with preserved thinking is in beta under the `compact-2026-09-04` header.